A real estate agent faces a mixed afternoon: listing photos that need touching up, a PDF brochure that needs edits, and a pile of follow-ups with no clear order. He'd like to handle all of it from Claude.

Two interactive connectors fit, as Anthropic described them on November 10, 2026. Interactive connectors bring a connected tool's interface into Claude. With Adobe's, users can ask Claude to retouch, edit and add effects to photos, and to highlight, edit and redact PDFs. With HubSpot's, users can prioritize pipeline tasks and follow-ups, then act on them in Claude.

The agent connects Adobe and HubSpot from Claude's directory and opens each from his chat. He asks Claude to retouch the photos and edit the brochure through Adobe, then turns to HubSpot to prioritize his follow-ups and act on them.